To ask Claude for a plan that fits you, say who you are, what field you work in, what you are after, and what Claude should produce. Filling in the two brackets below covers all four points:

```
I'm a [your role] and my work focuses on [your research area]. My goal is to accelerate my work using AI. Your goal is to make me a step-by-step plan.
```

"My goal" states the person's aim and "Your goal" assigns Claude its job. This wording comes from the goal-setting lesson of Claude Academy's AI Fluency for Scientists (beta).